An online furniture retailer opens a new Slack channel for each product launch. Its provisioning script turns Claude on immediately, while a separate nightly job grants tool access. Launch managers complain that their first conversation with Claude happens without the tools they expected.

The gap between the two jobs is the problem. In Claude Tag, which puts Claude in Slack, a Bundle is a named set of access that you attach to a channel. When you approve a channel through the Claude Tag API, the order is:

1. Set up the channel with `enabled` set to `true`.
2. Right after that, attach each Bundle that the channel needs.

Doing both in the same script run means the channel's first session has its tools. The retailer should move the attachment out of the nightly job. The Claude Tag API is a beta for Claude Enterprise organizations only.